# The four modes of Claude Code's agents-md plugin, compared

Claude Code ships with a built-in plugin called agents-md, which lets `AGENTS.md` files serve as project instructions in the same way that `CLAUDE.md` does. A single option, `instructionFiles`, decides its behaviour. In the table, "the engine" means Claude Code itself, as distinct from the plugin.

| Value | What reaches the context |
| --- | --- |
| `claude-md` | The engine loads `CLAUDE.md` only, and the plugin contributes nothing. |
| `claude-md-or-agents-md` (default) | `AGENTS.md` stands in when the project has no instruction files of its own. |
| `claude-md-and-agents-md` | Both kinds of file load side by side. |
| `managed-only` | Project and personal files are removed, while the organization's managed `CLAUDE.md` and the engine's memory remain. |

The two middle values differ in whether `AGENTS.md` substitutes or supplements. As a substitute, under the default, each `AGENTS.md` and `.claude/AGENTS.md` between the root and the working directory is loaded exactly where and how `CLAUDE.md` would be. A `Read` under a subdirectory also attaches that directory's `AGENTS.md`, unless a `CLAUDE.md` there claims it.

As a supplement, under `claude-md-and-agents-md`, every `AGENTS.md` up and down the tree loads beside `CLAUDE.md`. Duplicates are skipped: a file that `CLAUDE.md` already `@`-imports, or is a link to, is not loaded twice. The comparison goes by path first and by content second.

`managed-only` is the one value that subtracts. It drops the project's checked-in instruction files, its private ones and the person's own. One gap remains: the nested `CLAUDE.md` files that the engine attaches on `Read` are not yet an event, so they still arrive.